**How to recover a long conversation after the Claude API refuses a turn**

These steps apply to a multi-turn application on the Claude API, for example one using `claude-sonnet-5-6`, when a response comes back with `stop_reason: "refusal"`.

1. **Work out which call was declined.** Compaction, which replaces older messages with a summary, makes its own call to write that summary, and safeguards apply to it. If they declined the summary call, no summary exists and no fallback runs, so hold on to the original messages. Under threshold compaction the sign is a `compaction` block with `content` set to `null`.

2. **Don't resend or append.** The identical request to the identical model usually gets refused again. Adding a new user turn on top of a history that still contains the declined turn usually has the same result.

3. **Choose a way forward.** One option changes the conversation: delete the declined turn, reword it, or clear the history. The other changes the model: send the request to one of the fallback models, and keep later turns on whichever model answered. When `stop_details.category` is `general_harms` or `reasoning_extraction`, only changing the conversation is available.

4. **Open another thread if the app uses message threads.** A refusal calls for starting another thread, and the SDK's thread helper does so automatically. A declined summary is the exception to this rule.

5. **Count retries for each request.** A single user turn can produce several refusals, for instance one from an agent and more from its subagents, so the retry budget belongs to the request and not to the user turn.